A recipe assistant runs on the Claude API across Claude Fable 5.1 and Claude Haiku 5.5. Its developer never configured what happens when earlier turns get edited, saw no failures in testing, and assumed that the history handling was sound.

Silence proves little here. Both models have preserved thinking, which compares each replayed `thinking` block with the conversation that produced it, and the field `prefix_mismatch_behavior` decides what a mismatch does. The defaults differ by model and by surface, and an unset field can mean that the check is recorded but not applied. The developer should never leave it unset. The two explicit values are `"error"`, which fails the request, and `"drop_block"`, a stopgap that loses the reasoning after the edit point and keeps serving. Setting one of them removes the dependence on whichever default a model or surface has.